**Q: Once I've got a Zoom access token, what URL do I call and how do I attach the token? An example with env vars would help.**

In the partner-built Zoom plugin's authentication-flows guide (Anthropic's knowledge-work-plugins repository), the `ZoomS2SAuth` token manager class sends requests to `https://api.zoom.us/v2` plus the path, with the header `Authorization: Bearer <token>`. The Node.js and Python versions both do this. The Node.js usage example reads credentials from three environment variables, `ZOOM_ACCOUNT_ID`, `ZOOM_CLIENT_ID` and `ZOOM_CLIENT_SECRET`:

```javascript
const zoom = new ZoomS2SAuth(
  process.env.ZOOM_ACCOUNT_ID,
  process.env.ZOOM_CLIENT_ID,
  process.env.ZOOM_CLIENT_SECRET
);

const users = await zoom.request('GET', '/users?page_size=300');
```

That last call goes to `https://api.zoom.us/v2/users?page_size=300`.